An observability engineer runs a script that alerts the team whenever the headers used to send Office agents monitoring data are edited. It fired twice this week, though a colleague insists she only saved the same values again.

Both can be true. The Claude Compliance API endpoint `GET /v1/compliance/activities` records these updates as `org_office_agents_otlp_settings_updated` activities. The optional `otlp_headers_change` field describes the OpenTelemetry export headers and is `"set"`, `"cleared"`, `"unspecified"` or null. `"set"` is recorded for any non-empty submission, including resubmission of an unchanged value, so it does not prove that the headers differ. Null means the update neither set nor cleared them.

```
GET /v1/compliance/activities?activity_types[]=org_office_agents_otlp_settings_updated
```

Header values are never included, so the script cannot compare old and new headers from the activity. Its alert should say that headers were submitted, not that they changed.